**Q: My understanding is that under the clinical-trial-protocol skill, the PI doesn't have to take consent personally. Is that right?**

Yes. Protocol Section 10.1 (Informed Consent Process) in Anthropic's clinical-trial-protocol skill lets either the principal investigator (PI) or a qualified trained designee obtain consent. It must happen before any study-specific procedures. The language should be the participant's native language, at an 8th grade reading level and free of jargon. The process includes a verbal explanation, a written informed consent form (ICF), time to review it (at least 24 hours if possible), and answers to the participant's questions. Whoever obtains consent emphasizes that participation is voluntary and that the participant has the right to withdraw.